**Hi, still learning this. Our Claude traces show up, and the destination says Full content, but I can't find what was asked or answered anywhere. Did I break something?**

Not necessarily. **Full content** is a content mode on a Claude OpenTelemetry destination (the setting that sends Claude API spans to your observability platform), and choosing it doesn't always put prompts and responses in the spans. When they are missing despite that mode, your organization might have a HIPAA or FERPA data-handling restriction with Anthropic.

Before you keep changing the destination's settings, find out whether your organization has one of those restrictions in place with Anthropic.